**Decision guide: starting a project with Anthropic's commerce agents blueprint**

Anthropic's commerce agents blueprint is a working reference for building agents with Claude that take part in buying and selling. A team planning to use it can work through four questions.

**1. Whom will the agent represent?**

| The agent should act for | Kind of agent in the blueprint |
|---|---|
| The customer | Shopping agent |
| The store | Merchant agent |

Both kinds are covered by the same blueprint, so a team building for shoppers and a team building for a store start from the same reference.

**2. Where will it run?** Four platforms are supported: the Claude API, Amazon Bedrock, Google Cloud, and Microsoft Foundry. A team that reaches Claude through any one of these four can run the blueprint there.

**3. Does the team work in Claude Code?** If so, the blueprint has something for that tool, because it includes a Claude Code plugin.

**4. What design questions remain open?** Anthropic published a companion guide alongside the blueprint. A team deciding how to structure its agent, how to handle latency (response delay), or how to manage cost can turn to the guide, which walks through the architecture, latency, and cost techniques. The guide also covers how to evaluate an agent, so it is the document to consult when the team needs to judge the shopping or merchant agent that it has built.